# The Life Cycle of a Late-Arriving Tool

On Claude API models with preserved thinking, such as Claude Fable 5.2, the set of `tools` is part of what each `thinking` block is checked against. A tool that comes and goes therefore moves through states that never rewrite an existing entry.

| State | In `tools`? | What the application sends |
|---|---|---|
| Not yet available | No | Nothing |
| Just became available | Appended with `defer_loading: true` | `tool_addition` block |
| In use | Yes, text frozen | The stored array |
| Provider gone | Yes, still there | `tool_removal` block |

Both blocks ride in an appended `role: "system"` message that follows a user message, and both need the beta `mid-conversation-tool-changes-2026-07-01`.

**Who follows this cycle.** It suits a large catalogue that the model will mostly never use, where a tool enters only on the turn it is enabled. It equally suits tools that connect later: an MCP server, a plugin, or a permission granted partway through the session.

**Entry.** Appending works because a deferred tool that nothing has referenced is outside the compared prefix. A regular, non-deferred tool must never be appended. If the request includes the tool search tool, staying out until availability is required: search can find a deferred tool and call it, so listing it early as deferred exposes it.

**Use.** The description and schema cannot change. A version string, a date, a refreshed token or a live listing placed in the description counts as a re-render.

**Withdrawal.** No state deletes the definition. After `tool_removal` the entry stays in the array, and if the model calls the tool anyway, the application returns an ordinary "not available" error.